**Q: How do I know my CLI follow-up to a Claude Code cloud session actually went through?**

Look at what the command prints. Suppose you sent the message this way, from a machine logged in with `claude auth login`:

```bash
claude -p "your message" --cloud <session-id>
```

When the send succeeds, the output shows `Sent to cloud session.` together with the session ID and a view link. To watch the session work and read Claude's replies, go to claude.ai/code. The command behaves this way for Anthropic-hosted sessions and for sessions on a self-hosted environment, where your organization's own runner processes execute the work. Self-hosted environments are in public beta on Team and Enterprise plans.